**I want to stop sandboxed commands from overwriting a config file in my project folder. With the TypeScript Agent SDK, I can just give the filename relative to the working directory, right?**

Use the absolute path instead. The setting you want is `denyWrite` in `SandboxFilesystemConfig` (the `sandbox.filesystem` object), which lists file path patterns that are denied write access and defaults to `[]`. To block sandboxed writes to a file inside the session's working directory, list that file's absolute path:

```typescript
options: {
  sandbox: {
    enabled: true,
    filesystem: {
      denyWrite: ["/home/dev/myapp/config.json"]
    }
  }
}
```

Here `/home/dev/myapp` stands for the working directory of the session, and the `options` object is the one you pass to `query()`.